The cofounder of a meal-kit company asks two questions in the same meeting: how many requests did the Claude-powered menu assistant make last week, and what did they cost? The developer has been estimating both from application logs.

Claude Platform answers them through the Usage and Cost Analytics API, which is in beta. Token and request counts come from `GET /v1/organizations/analytics/usage`, and spending in USD comes from `GET /v1/organizations/analytics/cost`. With curl, every request must carry the beta header. For a Console organization using an Admin API key:

```bash
curl "https://api.anthropic.com/v1/organizations/analytics/cost?starting_at=$START" \
  -H "x-api-key: $ANTHROPIC_API_KEY" \
  -H "anthropic-beta: analytics-usage-cost-2026-08-24"
```

The SDKs and the `ant` CLI add that header on their own. In an SDK, the two endpoints sit under `client.beta.organization` as `.analytics.usage` and `.analytics.cost`.